An OCR pipeline might send Claude a lightweight page image but cut regions out of the full-resolution scan of that page. One conversion serves both files: divide Claude's pixel position by the dimensions of the resized image it processed, and keep the resulting values between 0 and 1. These relative coordinates multiply against the scan's width and height, the uploaded original's, or a screen's, depending on where the action happens. Acting on a HiDPI screen needs one further division, by the display scale factor.